Over lunch, two developers at a board-game rules app disagree. One remembers hearing that the hosted agent product keeps no data in some setups, and assumes that their own agent, which runs scripts in an Anthropic-provided container, is one of those setups.

It is not. Their agent uses a cloud sandbox in Claude Managed Agents (beta), meaning an environment whose config has `"type": "cloud"`. Managed Agents is not eligible for zero data retention (ZDR), and the exception the developer half remembered is narrow: it covers self-hosted Managed Agents under Legacy ZDR and nothing else. Self-hosted means that the sandboxes run on the developer's own infrastructure.

Any workload that needs ZDR cannot obtain it from cloud sandboxes. For the board-game app, sessions are stateful resources, and their transcripts persist until the team deletes them.